Fifteen tools appear on one k-ID listing in the Claude marketplace. Seven names begin with `lookup_`: `lookup_legal_horizons`, `lookup_market_insights`, `lookup_online_safety_resources`, `lookup_recent_updates`, `lookup_regulation`, `lookup_regulation_events`, and `lookup_state_laws`. Two begin with `search_`: `search_kb_semantic` and `search_primary_sources`. The remaining six are `compare_regulations`, `discover_sections`, `fetch_source_content`, `get_metric_glossary`, `market_profile`, and `submit_feedback`. Together they make up the tool list of neimo., k-ID's regulatory research assistant for children's digital safety.